**Field descriptions in Ruby structured output models**

*My field is called `reason`, which is vague. With the Anthropic Ruby SDK, can I explain in the schema itself what Claude should put there?*

Yes, with the `doc:` keyword. It adds a description to a field, which makes the schema generated for structured outputs more informative. Write it after the field's name and type in the declaration, inside your `Anthropic::BaseModel` subclass (the class that defines the output shape):

```ruby
class FamousNumber < Anthropic::BaseModel
  required :value, Float
  optional :reason, String, doc: "why is this number mathematically significant?"
end
```

The `reason` field now carries the text "why is this number mathematically significant?" as its description. The `value` field has no `doc:` here, since the keyword is something you add per field.